Before sending Claude a JSON schema for its response, confirm the model ID. The eligible Haiku models are `claude-haiku-4-5-20251001` and `claude-haiku-5-5`. Sonnet is covered by `claude-sonnet-4-6`, `claude-sonnet-5`, `claude-sonnet-5-5`, and `claude-sonnet-5-6`. For Opus, the choices are `claude-opus-4-5-20251101`, `claude-opus-4-6`, `claude-opus-4-7`, `claude-opus-4-8`, `claude-opus-5`, `claude-opus-5-5`, and `claude-opus-5-6`. The rest are `claude-mythos-preview`, `claude-mythos-5`, `claude-mythos-5-1`, `claude-mythos-5-2`, `claude-fable-5`, `claude-fable-5-1`, and `claude-fable-5-2`. All twenty support structured outputs, although Claude 5.5 and earlier models follow some different rules and limits.